**Q: I was thinking of kicking off the report download automatically as soon as my MCP App finishes loading its data in Claude. Good idea?**

Tie it to a click instead. Send the `app.downloadFile` request when the user clicks a control in the view, meaning the rendered instance of your MCP App's UI in Claude, and do it while that view is on screen. Each accepted request brings up Claude's **Download file** dialog, which asks the user to confirm, and the user should be expecting that dialog when it appears. An export button works well: load your data first, then call `app.downloadFile` from the button's click handler. The method needs `@modelcontextprotocol/ext-apps` 1.1.2 or later.